Holding one agent session to 125 cents, or $1.25, is a single Python call in the Claude Managed Agents beta:

```python
client.beta.sessions.create(agent=agent.id, environment_id=environment.id, budget={"type": "limit", "max_list_cost": {"amount": "125", "currency": "USD"}})
```

For a different cap, the developer changes the number of cents in `amount`. The string `"limit"` stays as it is, because every session budget uses that value for its `type` field, which the C# and Go SDKs name `Type`. On Amazon Bedrock, session code like this usually has to be adapted.